**Q: My Agent SDK app gets "There's an issue with the selected model" with no suggestion attached. In the Claude Code CLI it tells me to run `/model`. What's the equivalent in code?**

The Agent SDK leaves the hint out because your program sets the model. The meaning is the same as in the CLI: the model name wasn't recognized, or your account lacks access to it.

Fix it where you configure the model. In TypeScript, set `model` on `Options`. In Python, use `ClaudeAgentOptions(model=...)`:

```python
options = ClaudeAgentOptions(model="sonnet")
```

Here `sonnet` is an alias, which suits the Anthropic API; on a third-party provider, pin a current model version. Also handle the structured `model_not_found` error, so your app can offer its own retry or model picker.